**Live publishing or a pull request: how Claude ships a 3B workflow**

In a git-synced space, workflow changes that Claude publishes arrive as a pull request to the connected repo instead of being published live. Outside that case, Claude can publish live. Before publishing, it can create the workflow, write and revise its steps, test them by running code in a sandbox, and checkpoint what has changed. The Claude marketplace listing describes these abilities as part of the Tines 3B connector.